**Version, beta and workspace values on a vault credential request**

A request that reads a vault credential through the Claude API can carry a version string, a list of beta values and a workspace ID string, all as optional headers. The version goes in `anthropic-version`, the array of AnthropicBeta values goes in `anthropic-beta`, and the workspace ID goes in `anthropic-workspace-id`. The beta endpoint that accepts these three is Retrieve a Credential (`GET /v1/vaults/{vault_id}/credentials/{credential_id}`).